# Code review: a shell script that pulls Claude Enterprise token usage

The pull request touches an existing job that calls the Claude API's Get Token Usage Over Time endpoint with cURL.

```bash
curl -G https://api.anthropic.com/v1/organizations/analytics/usage_report \
    -H 'anthropic-version: 2026-10-21' \
    -H "Authorization: Bearer $ANTHROPIC_API_KEY" \
    -d 'starting_at=2026-09-01T00:00:00Z'
```

**Endpoint.** This is a legacy report, acceptable for a job that already depends on it. Had this been a new integration, I would ask for `GET /v1/organizations/analytics/usage`. The organization has to be on a Claude Enterprise plan.

**Headers.** Authentication looks right: `Authorization: Bearer $ANTHROPIC_API_KEY` carries the key, which needs the `read:analytics` scope. Sending `anthropic-version: 2026-10-21` is fine, and that header is optional.

**Query.** The call is minimal, with only the required `starting_at`. Using `curl -G` with `-d` is how the value gets passed as a query parameter. Please keep the trailing `Z`, since the timestamp must be RFC 3339 and timezone-aware.

**Change requested: paging.** The script reads one response and stops, so it drops data whenever `"has_more": true` comes back. Put the response's `next_page` value in a variable and send it as `page`, with the other parameters unchanged:

```bash
curl -G https://api.anthropic.com/v1/organizations/analytics/usage_report \
    -H 'anthropic-version: 2026-10-21' \
    -H "Authorization: Bearer $ANTHROPIC_API_KEY" \
    -d 'starting_at=2026-09-01T00:00:00Z' \
    -d "page=$NEXT_PAGE"
```

Loop until `has_more` is false, at which point `next_page` is null. Handle HTTP 410 as well: a cursor can expire once the data refreshes, and the script must then begin again at page one.